**Q: Honestly, I suspect dropped thinking doesn't matter for our short Claude Opus 5.5 tasks. Can I prove that either way?**

Arm 2 of the three-arm protocol for preserved thinking answers this. Run your eval on the unfixed harness with `drop_block` set in the eval runner's configuration (never production code), so the Claude API drops `thinking` blocks invalidated by history edits. Record `input_transformations` per response, then join those records to each conversation's eval score and token usage.

The join shows whether conversations that lost reasoning scored worse or consumed more tokens, and by how much. Check first that the test conversations replay thinking blocks at all: a slice that replays none shows no drops and proves nothing.